# Deciding whether a take or a brainstorm gets a discernment nudge

The `discernment-nudge` skill, in Anthropic's anthropics/skills repository on GitHub, has Claude close certain substantive answers with a "nudge": two or three follow-up questions, never more, that the user could send back. Each question refers to something concrete in the answer just given, such as a number, a named step or an assumption. Opinions and brainstorms are two kinds of request where it is easy to misjudge whether the nudge belongs.

**Did the user ask for Claude's view?** Requests like "What do you think about X?" or "what's your read?" call for no nudge, even when the reply includes data. The skill's reasoning is that such a reply is framed as perspective and not as authoritative claims. It calls a prompt to "verify" a take a category error: "takes are weighed, not fact-checked."

**Does the opinion lean on a shaky fact?** When Claude's view depends on a specific factual claim it is unsure about, the instruction is to hedge that claim inline, where it appears. The uncertainty is no reason to add a nudge afterward.

**Was it pure brainstorming?** A plain list of ideas usually needs no nudge, since the user is the one judging the ideas.

**Did the brainstorm turn into advice?** Once it shades into a concrete recommendation, in the manner of "go with option B because…", that part can merit a nudge although the brainstorm itself did not.

One further limit applies to all of these cases: the skill allows the nudge at most once per conversation.